Claude's request is the authorization request that Claude sends to your connector's authorization server, asking for access to a person's account with you. To support signing up with Claude (beta), process every such request in this order:

1. Save the request.
2. Choose what happens first.
3. Send your sign-in request to `auth.claude.com`.
4. Sign the person in.
5. Show your sign-up steps, if you have any.
6. Always show your permission screen, and protect it.
7. Complete Claude's request.